**What does the `auto` permission mode actually do in the Agent SDK? Is it just "approve everything"?**

No. In the Claude Agent SDK, `auto` is a permission mode in which a classifier model looks at actions before they run. Shell commands and network requests are examples of what it reviews. For each action that it reviews, the classifier makes one of two decisions: it allows the action or it blocks it.

The mode you may be thinking of is `bypassPermissions`, which auto-approves tool uses without prompting, apart from certain actions that no mode auto-approves. Auto mode works differently, because a reviewed action can be refused. Keep in mind that auto mode has model and provider requirements, so it isn't available with every model.